Omar does the books for a family bakery that uses Zoho Books, takes card payments through Square, and pays a few freelancers through PayPal. Before year-end contractor forms are due, he wants to know how data gets pulled from each of those systems.

The answer is in one file of the tax-season-organizer skill, part of Anthropic's small-business plugin: `reference/connector-queries.md`. It explains how to pull data from each supported ledger, namely MYOB, NetSuite, QuickBooks, Xero and Zoho Books, and from PayPal, Square and Stripe.

The file also covers the vendor-level fallback. That matters when a ledger doesn't return payee detail; QuickBooks, for example, may return only category-level totals, in which case the user needs to export a Transaction List by Vendor. Omar should note that Square holds no payments to external parties through the connector, so the skill names it as a source with nothing to contribute to 1099 prep.